To keep long sessions lean, Sven's refactoring tool drops old `Read` results from the conversation. Since that change, edits sometimes fail with `File has not been read yet`, even though the file was read earlier.

The fix in the TypeScript Agent SDK, v0.2.83 or later, is `seedReadState(path, mtime)` on the `Query` object. It marks a file as already read, so a later Edit doesn't fail with that error. `mtime` is the file's modification time at the moment of the earlier read, in whole milliseconds since the epoch.

```typescript
// stat was captured when the file was first read
await q.seedReadState("src/billing.ts", Math.floor(stat.mtimeMs));
```

If the file on disk changed after that time, Claude Code skips the mark. The promise resolves whether or not the file was marked, so Sven can't treat a resolved call as confirmation.